The computer use tool, Claude's feature for controlling a desktop with screenshots, mouse, and keyboard, is in beta in the Messages API for Claude Opus 4.7, Claude Opus 4.6, Claude Opus 4.5, Claude Sonnet 4.6, and Claude Haiku 4.5. That five-model beta list applies on the Claude API, Claude Models on Google Cloud (Anthropic managed and Google managed), Microsoft Foundry hosted on Anthropic, Amazon Bedrock (bedrock-runtime), and Claude Platform on AWS.